`quickdesign spy add <slug-url>` can return a 400 error with this message:

```
Could not resolve "..." to a numeric Facebook page ID
```

It means that the Playwright probe in QuickDesign's backend, which turns a Facebook slug into a numeric ID, has given up. The QuickDesign skill tells Claude not to keep trying other URL variants at this point. Claude should instead ask the user for the brand's numeric Facebook page ID.